A platform engineer at a logistics company has been tracking her organization's Claude keys in a spreadsheet that teammates forget to update. She wants a script to pull the list directly from Anthropic instead.

The Claude API has an endpoint for this among its beta organization endpoints: List API Keys. It is a `GET` request to the path `/v1/organizations/api_keys`, so the full URL is `https://api.anthropic.com/v1/organizations/api_keys`. The response is a paginated list of the organization's API keys, which means it arrives in pages that her script can request one after another.

```bash
curl https://api.anthropic.com/v1/organizations/api_keys \
    -H 'anthropic-version: 2026-10-21' \
    -H "Authorization: Bearer $ANTHROPIC_API_KEY"
```

The keys come back in the response's `data` array, and she can rebuild her spreadsheet from that array on each run.